**I believe it's safe to rerun the call that sets up a Slack channel for Claude Tag, even if somebody already set that channel up in claude.ai. Am I right?**

Yes, the request can be repeated. In the Claude API's beta Organization endpoints, this call sets a Slack channel up for Claude Tag and returns the channel with its identifier:

```
POST /v1/organizations/claude_tag/slack_channels
```

If the channel is already set up, the call returns the existing channel. That applies however the setup happened: in claude.ai, by Claude's first use in the channel, or by an earlier request. In each of those cases the response gives you the channel that already exists.